**Q: Why pair assistant-ui with Claude Managed Agents at all? What does each side contribute?**

The README of the assistant-ui quickstart in Anthropic's claude-quickstarts repository describes an agent app as having two halves. The chat UI wants a message array to render and callbacks to fire. assistant-ui covers that half with its primitives (composer, thread, tool cards, an approval gate) and asks you to bring the runtime. The agent wants a durable place to think, a sandbox to run code, and a loop that survives your tab closing. Claude Managed Agents covers that half by giving you the session, and it asks you to bring the surface. In the README's words, "Each ships the half the other doesn't."